# Worked example: getting work back in Claude Desktop

Mara uses Claude Desktop v19.39161.4 (2026-12-18) on a Mac, and her installation is not a third-party deployment. Three things go missing in one day, and each has its own remedy.

**Morning: a closed window.** She chooses File > New Window to open a session window for her Code sessions. Version 19.39161.4 gave each such window its own sidebar for switching sessions and its own split view, along with a name and a color that she can pick. She names the window, arranges two sessions, and then closes it by accident. In the Code tab she presses Cmd+Shift+T, and the window that she just closed returns with its sessions and layout. On Windows and Linux the shortcut is Ctrl+Shift+T. A colleague on a third-party deployment got neither the window additions nor the shortcut in that version.

**Noon: a session that left the list.** An older Code session no longer appears. She opens the page that lists all her Code sessions and uses "Find missing sessions", which v19.39161.1 (2026-12-17) added. It brings back sessions on this computer that disappeared from the list.

**Evening: an interrupted task.** An update cuts off a task running on her computer. Since v19.39161.1, tasks and scheduled runs on the computer that were cut off by a quit, an update or a crash in the last 24 hours continue when Claude starts again or when she opens them. Her task resumes. She no longer wants a second task, so she presses Stop, which ends it for good.